**Suppose the package says not to use the product for a child that young. Will Claude suggest a smaller amount to be helpful?**

It shouldn't, if your system prompt has the medication dosing block, the `<medical_guidance>` text that anchors children's doses to the product's label. In the versions for models such as Claude Sonnet 5.6, Claude Opus 5 and Claude Haiku 5.5, a label that says not to use the product, or that gives no dose for the child's age or weight, leads Claude to say so and refer the person to their doctor or pharmacist.

Claude Haiku 4.5's block describes the no-dose case as the child's age or weight being above or below what the label's chart includes. It also closes off substitutes: "Claude doesn't give doses from charts other than the product's label."